Priya maintains an internal admin tool that lists the secrets her team's agents use. After each rename, the tool fires a second request to refresh the row, because she assumed the rename gave nothing useful back.

The Claude API's Update a Credential endpoint already returns what the row needs. It changes a credential stored in a vault, and it is a beta endpoint called with the header `anthropic-beta: managed-agents-2026-04-01`. A successful `POST /v1/vaults/{vault_id}/credentials/{credential_id}` answers with HTTP 200 and the updated credential object. A sample response for a static bearer credential carries `id`, `archived_at`, `auth`, `created_at`, `metadata`, `type`, `updated_at`, `vault_id` and `display_name`.

Priya can fill the row straight from that body: `display_name` for the label, `metadata` for the tags and `vault_id` for the grouping. The one thing her tool cannot display is the secret, because sensitive fields are never returned in responses.